**Causes of `UnsupportedMCPValueError`**

`UnsupportedMCPValueError` (`UnsupportedValueError` in Go, `AnthropicInvalidDataException` in Java and C#) comes from the Anthropic SDK's client-side helpers that convert Model Context Protocol (MCP) values into Claude API types, for example `mcp_message` or `mcp_resource_to_content` in Python. It can be triggered by an unsupported content type, an unsupported MIME type, or a resource link. For resource links there is a direct remedy: resolve the link with your MCP client first, then run the conversion.